**Every click is shifted the same way**

A desktop agent on the Claude API whose clicks all miss in the same direction probably has a scaling bug. The computer use tool, which gives Claude screenshot, mouse and keyboard control, yields coordinates measured against the screenshots it was given. Applying them unchanged to a display of another size produces a steady offset. The remedy is to scale both x and y by screen size divided by screenshot size. A macOS Retina display adds a device pixel ratio of 2, so either downscale its screenshots by 2x or halve the returned coordinates before issuing the click.